For a developer building retrieval into a Claude application, Claude Academy has lessons on chunking text, text embeddings, BM25 lexical search, reranking results and contextual retrieval. Alongside them are lessons on the full RAG flow, its implementation and a multi-index RAG pipeline, where RAG stands for Retrieval Augmented Generation. All of these sit in the course "Claude with Google Cloud's Vertex AI", in the module titled "Retrieval Augmented Generation".